**We're choosing between the Anthropic-managed and Google-managed options on Google Cloud. Does either one restrict streaming to certain Claude models?**

Neither does. Message streaming through the Messages API is available on every Claude model, on both Claude Models on Google Cloud (Anthropic managed) and Claude Models on Google Cloud (Google managed). The same holds for the Claude API, Amazon Bedrock, Amazon Bedrock (`bedrock-runtime`), Claude Platform on AWS and Microsoft Foundry, so streaming support won't decide this choice. If AWS ever joins your shortlist, note one caveat: Amazon Bedrock's `bedrock-runtime` endpoint supports streaming for all models but does not stream plain server-sent events (SSE).